**Q: New here. The email-agent demo's design talks about "UI State" and "Components". What do those two words mean?**

Both terms come from the UI State and Components Specification of the email-agent demo in the anthropics/claude-agent-sdk-demos repository, and each has a narrow meaning there.

UI State is persistent, structured data that represents application state. Expenses, packages and tasks are the examples given. It is the data itself, with nothing about appearance.

Components are React components that render that UI state in the chat interface. A list of packages is UI State, and the timeline that displays those packages in the chat is a Component.